**Q: The MCP SDK I use doesn't support an official extension I need. Doesn't that make it non-conformant?**

No. Implementing extensions is optional for a Model Context Protocol SDK, and protocol conformance does not depend on it. Extensions are additions beyond the core protocol, and the maintainers of each SDK have full autonomy to decide which of them, if any, they support.

As a result, an extension being official doesn't tell you that your SDK has it, and two SDKs can make different choices. To find out, read the SDK's own documentation: an SDK that supports extensions should list there which ones it supports.